Developers starting a TypeScript project on Claude Managed Agents work through the Anthropic SDK. The command `npm install @anthropic-ai/sdk` adds it to the project, and one line brings the client class into a file:

```typescript
import Anthropic from "@anthropic-ai/sdk";
```

Anyone searching the client for the Managed Agents calls should look one level down. Agents are made with `client.beta.agents.create`, environments with `client.beta.environments.create` and sessions with `client.beta.sessions.create`, because these methods are grouped under `client.beta`.